Exactly two numbers tell the Claude Messages API's `mouse_move` tool where to put the cursor. The first is x, the distance in pixels from the left edge, and the second is y, the distance in pixels from the top edge. The array's minimum and maximum item counts are both 2. In the `computer` toolset, this pair is the `coordinate` field of `ComputerMouseMoveInput`.

```
ComputerMouseMoveInput object
  coordinate: array of number
    minItems: 2, maxItems: 2
```